**Q: No Shopify, no Stripe, just a sales CSV export. I believe the content-strategy skill in Anthropic's Small Business plugin still works with that. Correct?**

Correct. When Shopify and Stripe were added as sources for the content-strategy skill, the sales-CSV path was kept, and the skill states that it "still produces the same brief." That brief is the strategic output covering what to push, what to offer and what to hold, built from actual sales data. This fits the plugin's README, which says every skill still works with no tools connected, from a CSV export, a pasted email, an uploaded PDF or plain conversation, and that connectors make it deeper.